Actions and assistants are the subject of the tools `create_action`, `get_assistant_actions` and `update_assistant`, which Claude can receive from a CRM (customer relationship management) Connector. Three further tools in the same list refer to a sidebar, a share URL and dismissing objects: `open_sidebar`, `get_share_url` and `dismiss_objects`. All six are named in the Claude marketplace listing on claude.com for the Day AI Connector.